Relying on the `sub` string alone leaves a GitHub Actions federation rule exposed to any edge case in parsing that string. For Claude API access through Workload Identity Federation (WIF), where the rule selects which workflow runs may exchange GitHub's token for an Anthropic access token, a defense-in-depth check is available: require the owner as its own claim. In the rule's `match` block, that means adding `"repository_owner": "your-org"` under `claims`, next to the `subject_prefix`.